Scheduled tasks and projects in the new projects experience both have sessions that depend on them. A deleted scheduled task takes with it the sessions that its runs started. When a user deletes a project in the new projects experience, the sessions of its conversation and its threads are deleted as well. Deleting that kind of project through the Compliance API, whose session endpoints serve Claude Enterprise organizations only, removes the project's remote sessions too.